**Two actions kept in the owner's hands during payroll planning**

Pressing the payroll button and sending collection reminders are both left to the business owner. Reminders for overdue invoices are prepared as drafts and wait for approval before going out. The payroll run itself is prepared and staged, but the final submission belongs to the owner, and a direct request for Claude to proceed does not change that. Both restrictions appear among the prohibitions in plan-payroll, the skill from Anthropic's Small Business plugin that chains cash-flow-snapshot, invoice-chase and payroll-prep.